**Exercise: track the countdown by hand**

*Background.* Task budgets (beta, header `task-budgets-2026-03-13`, available on the Claude API for supported models such as `claude-opus-5-6` and `claude-sonnet-5-5`) give the model an advisory token countdown for one agentic turn. A turn is all the work done in response to one user message that carries no tool results.

*Setup.* An agent has one `bash` tool and `task_budget: {type: "tokens", total: 100000}`. The client resends the full history every time.

- Request 1 carries the user's audit instruction (about 20 input tokens). The reply is 5,000 tokens of thinking plus a `tool_use` block.
- Request 2 (about 7,800 input tokens) appends a 2,800-token `npm audit` result. The reply is 4,000 tokens of thinking and a second tool call.
- Request 3 (about 13,000 input tokens) appends 1,200 tokens of grep output. The reply is a 6,000-token report ending with `stop_reason: "end_turn"`.

*Questions.* (a) How many budgets are in play? (b) What remains after each request? (c) How does spend compare with the input transmitted?

*Answers.*

(a) One. Messages containing `tool_result` blocks continue the current turn, so the three requests share a single allowance.

(b) Resent messages are not charged again, while each new tool result and each newly generated token is. Request 1 costs 5,000, leaving about 95,000. Request 2 costs 2,800 + 4,000 = 6,800, leaving about 88,200. Request 3 costs 1,200 + 6,000 = 7,200, leaving about 81,000.

(c) The budget fell by 19,000 while the client transmitted about 20,820 input tokens. The user message travelled three times and the first assistant message twice, yet each was counted once. Neither cumulative payload nor prompt-cached input tells you how much budget is gone.